Braze events, custom attributes, and DAU data are all reachable from Claude through listed tools. Events have `get_events`, `get_events_list`, and `get_events_data_series`; custom attributes have `get_custom_attributes`; and `get_dau_data_series` is the DAU tool. A Braze marketer gets these five tools from the Braze connector, whose stated uses include analyzing trends and providing insights.